**HubSpot before and after Claude: a comparison**

The Claude Platform case study on HubSpot, a customer platform company, describes a shared starting problem: too much manual work competing for too little time. Marketing struggled to keep context consistent across campaigns, engineers lost significant hours to migrations and maintenance, and customer success managers (CSMs) could not extend personalized guidance past their highest-priority accounts. Three tasks show what changed.

| Task | Without Claude | With Claude |
|---|---|---|
| Personalized customer content | One CSM needed an hour or more per customer. | CSMs generate personalized follow-ups in minutes. |
| Complex technical troubleshooting | It took 3-5 days. | It took under an hour when CSMs used Claude for direct troubleshooting of customer escalation workflows. |
| Frontend migration for the 2025 rebranding | It would have required months of manual work. | Teams used Claude Code to accelerate it. |

The first row draws on Sarah Caruthers, Senior Customer Success Manager at HubSpot. "It would take me an hour, maybe even more, to create personalized content for a customer," she said. "I had to reserve that personalization for key customers rather than applying it to my full book of business."

Behind the third row is HubSpot's distributed codebase, in which thousands of services interact daily. Large migrations and unfamiliar code came with a learning curve that slowed teams down. The "months" estimate is the case study's description of what the manual route would have cost.

The troubleshooting figure needs its qualifier. It comes from HubSpot's internal analysis of select implementations within specific departments through 2025, it is illustrative only, and outcomes vary by configuration, usage and context.